**Q: We haven't connected SCIM to Claude for Government. Does that stop us from controlling which models people get and how much they can use?**

No. A person's model access and usage limits come from their seat tier, and an organization owner can assign seat tiers on the Users page with no SCIM connection.

What you lack without SCIM, the protocol your identity provider uses to push users and groups, are the features that act on directory groups. Three features depend on those pushed groups: provisioning rules, group mappings, and group-specific settings. To use any of them, a tenant administrator has to connect SCIM first.